`match.claims` restricts which verified JWTs a federation rule applies to when the rule is created through the Claude API's beta Create Federation Rule endpoint (`POST /v1/organizations/federation_rules`). Anthropic's example rule, `prod-deploy-pipeline`, requires four claims:

```json
"match": {
  "claims": {
    "event_name": "push",
    "ref": "refs/heads/main",
    "repository_id": "123456789",
    "repository_owner_id": "987654321"
  }
}
```

Every value is a JSON string, including the two IDs made of digits, which are written in quotes.